`ANTHROPIC_API_KEY` takes precedence over `ANTHROPIC_AUTH_TOKEN` in the Claude SDK and the `ant` CLI: with both variables set, the API key is what gets sent. This matters for the Claude Admin API in a Claude Console organization, where calls that invite people or that add, change or remove members go out with an `org:admin` access token held in `ANTHROPIC_AUTH_TOKEN`. Unset the key variable first. The sign-in below also makes `admin` the CLI's active profile, including for other shells, until you switch back.

```bash
unset ANTHROPIC_API_KEY
ant auth login --profile admin --admin
export ANTHROPIC_AUTH_TOKEN=$(ant auth print-credentials \
  --profile admin --access-token)
```